**Q: `ant apply` or Terraform for Claude Managed Agents? Our two leads disagree and I have to pick by Friday.**

Ask whether the project already uses Terraform. Both tools can manage Claude Managed Agents resources. `ant apply` is a command of the Anthropic CLI, `ant`, and the alternative is the Anthropic Terraform provider, published as `anthropics/anthropic`.

For a project with no Terraform in it today, `ant apply` is the recommended way. If Terraform is already part of the project, the provider is available for managing those resources. Tell both leads that the provider is in beta, so choosing it means planning for breaking changes, and that it should run on Terraform 1.11 or later.